When a customer supplies a STEP file, Claude for Manufacturing treats the geometry as something to read and not to alter. The bodies land in a new document, where bounding box, volume and planar and cylindrical faces are inspected read-only, with no sketching, extruding or editing. Two cautions apply: the file must sit on the machine where Fusion runs, and the import has never been run through the connector, so it is unverified. This route is path C1 of `rfq-to-quote`.